A freelance integrator, Tomasz, used the short permission `phone:read:audio` for one Zoom Phone feature and assumed every other feature had a similarly short form. He was looking for a plain `phone:read` scope for blocked lists and found none.

The granular scopes reference in the Zoom plugin for Claude (anthropics/knowledge-work-plugins) shows the difference. A granular scope is the OAuth permission string listed for an API endpoint. Every Zoom Phone Audio Library endpoint has three variants: no suffix, `:admin` and `:master`. Getting an audio item, for instance, lists:

```
phone:read:audio
phone:read:audio:admin
phone:read:audio:master
```

The Auto Receptionists, Billing Account, Blocked List and Call Handling endpoints list only `:admin` and `:master` forms. For blocked list details, Tomasz chooses between `phone:read:blocked_list:admin` and `phone:read:blocked_list:master`.